# OIDC Federation Issuers and Rules in the Claude API Compliance Activities Feed

Two objects work together in OIDC federation, and the Claude API's compliance activities feed, served by GET `/v1/compliance/activities`, records the creation of each. An issuer registers an external identity provider that federation rules can trust for workload authentication. A rule allows tokens from an issuer to authenticate as a service account, a user or an OAuth app.

Registering an issuer produces an activity of type `platform_federation_issuer_created`, described by the object `PlatformFederationIssuerCreated`. The new issuer is identified by `federation_issuer_id`, a tagged ID such as "fdis_...", and `issuer_url` gives the URL of the external OIDC identity provider. A third field, `jwks_source`, reports how the issuer's token-signing keys are obtained. Its typical values are "discovery", meaning the issuer's OIDC discovery document, "explicit_url", meaning a fixed JWKS URL, and "inline", meaning keys supplied directly at registration. The set is open, because an unrecognized source is recorded verbatim.

Creating a rule produces `platform_federation_rule_created`. Besides `actor`, its non-optional fields are `federation_rule_id` (such as "fdrl_..."), `federation_issuer_id`, `target_type`, `oauth_scope` and the boolean `applies_to_all_workspaces`. Here `federation_issuer_id` names the issuer that the rule trusts, so a reader can match a rule activity to an issuer activity that has the same ID. The `target_type` field states what the rule authenticates as, typically "service_account", "user" or "oauth_app". Like `jwks_source`, it records an unrecognized kind verbatim.

The rule creation activity is only a partial description of the rule. A rule may additionally match on token claims or on a condition expression, and neither is included in this event.